**Quick mapping wanted: which browser member returns which kind of block?**

Results for Claude's browser use tool (`browser_toolset_20260801`) fall into three groups:

| Members | Result content |
| --- | --- |
| `screenshot`, `zoom` | An `image` block is required. |
| `new_tab`, `list_tabs`, `switch_tab`, `close_tab` | Exactly one `browser_state` block is returned. |
| All others | A `text` block is returned. |

The second row holds the tab-management members, whose result has no text or image beside that single block. In the third row, the text takes one of two forms. An action such as a click gets a brief acknowledgment like `Clicked element ref_2.`, while a member that produces output, such as `read_page`, returns that output as the text. No member outside the first row is obliged to return an image.